**Citing the requirement: three hard cases in the ncr-writeup skill**

A nonconformance report (NCR) is the formal record that something did not meet its requirement. In Anthropic's Claude for Manufacturing plugin, the `ncr-writeup` skill builds each NCR around four questions: what was found, against which requirement, how many parts, and where those parts physically are. The second question asks for a citation to a document and a locator, and three situations make that citation difficult.

The first is a requirement that genuinely cannot be found. The skill instructs Claude to flag the NCR as blocking and to list what was searched. It must not invent a requirement to fill the gap. In the site's Quality Register, the dashboard of NCRs run through the plugin, such an NCR carries the status `blocked`.

The second is a subjective finding. An inspector may report only that the "surface looks wrong," which is an impression and not a measurement like "Hole diameter 0.512 in." The skill captures the finding as it was observed, sets the subjective flag, and adds a note that no measurable requirement was cited.

The third is a print that exists in two revisions, both in circulation. Here the skill records both revisions and states which of them the part was built to. Its instructions remark that this situation "is often the finding rather than a nuisance."